On a small team shipping a desktop app for remote sales calls, the server engineer has been asked to supply whatever the app needs before it can open a Zoom meeting, and he wants a clear list of his duties. The authentication pattern for the Zoom Meeting SDK on Electron, part of the partner-built Zoom plugin in Anthropic's knowledge-work-plugins repository, gives the backend three jobs. First, it accepts meeting context inputs. Second, it generates a Meeting SDK JWT, the signed token that the Electron app will send to the SDK's auth module, and that token is short-lived. Third, it returns the token to an authenticated Electron client session. His service therefore hands the JWT to a client session that has been authenticated, and the Electron app carries the process on from there.